**Message Batches API requests can carry `mcp_servers`**

`mcp_servers`, the parameter through which Claude's beta MCP connector reaches remote Model Context Protocol servers, is valid in Message Batches API requests. Pricing for the tool calls does not depend on the route: an MCP tool call made through the Batches API is priced like one in a regular Messages API request. One condition can block it. If the organization's **Allow access to the MCP connector** setting is off, each request in the batch that includes `mcp_servers` receives an `errored` result.